**Does the org usage report split out cached tokens, or is it just input and output?**

It splits them out. The `usage` object on each row from the Claude API's beta Get Token Usage By Dimension endpoint (`GET /v1/organizations/analytics/usage`) contains:

- `uncached_input_tokens`, the uncached input processed
- `cache_read_input_tokens`, the input read from the cache
- `cache_creation`, an object with `ephemeral_1h_input_tokens` and `ephemeral_5m_input_tokens`
- `output_tokens`, the tokens generated
- `total_tokens`, the total across all token types
- `requests`, the number of API requests, which can be null
- `server_tool_use.web_search_requests`, the number of web searches made

One caveat applies to `requests`: for sandbox or code-execution events it counts execution spans rather than HTTP requests, and those rows show `product: null`.